**Q: I assumed one Claude API endpoint returns both tokens and dollars. Which one is it?**

The Usage & Cost Admin API splits them across two main endpoints, so you choose by the unit you need.

The **Messages Usage API** (`usage_report/messages`) returns token-level usage data with flexible grouping. Use it for questions such as how many output tokens were consumed.

The **Cost API** (`cost_report`) returns financial data in USD with service breakdowns. Use it for questions about spending.

Both paths sit under `https://api.anthropic.com/v1/organizations` and need an Admin API key. One exception matters when you compare the two: Priority Tier uses a different billing model, so its costs never appear in the cost endpoint, although its usage can be tracked in the usage endpoint.